Following a Friday deployment, Chloe gets two complaints: developers' Claude sessions hung for several minutes, and her end-of-session cleanup script never ran. She had recently told the service to wait five minutes for running work but left the container's kill timer at 90 seconds.

This is a mismatch in her Claude Code self-hosted environment (public beta on Team and Enterprise plans). Her runner, the process executing cloud sessions, was still in its `--drain-wait-sec` wait when the stop timeout ran out. In that case the host kills the runner with work still running, and its sessions get no `post-session` hook. The runner also doesn't deregister, so the control plane can take a few minutes, sometimes longer, to requeue those sessions.

Chloe raises `stop_grace_period` (`terminationGracePeriodSeconds` on Kubernetes) to at least the wait plus 80 seconds at default settings. For `--drain-wait-sec 300`, that is 380 seconds.